The Intuit Accountant Suite connector for Claude lists five account tools and five attachment tools. The account tools share the prefix `accounts_`, and the attachment tools share the prefix `attachments_`:

```
accounts_balances
accounts_create
accounts_get
accounts_search
accounts_update

attachments_begin_upload
attachments_upload
attachments_link
attachments_search
attachments_delete
```

Both groups belong to a connector built for accounting and bookkeeping firms that work on QuickBooks client books.